# Troubleshooting the `ant` CLI and Claude API credentials

`ant` is Anthropic's command-line tool. These entries cover setup problems that can come up before a first Claude API request.

## The shell can't find `ant` after `go install`

A source install puts the binary in `$(go env GOPATH)/bin`. If that directory is missing from your `PATH`, add it:

```bash
export PATH="$PATH:$(go env GOPATH)/bin"
```

Check your toolchain too. Go 1.26.11 or later is required for this command:

```bash
go install github.com/anthropics/anthropic-cli/v2/cmd/ant@latest
```

## I signed in on Windows, but my script doesn't find the sign-in

Look at where each step happened. If you installed `ant` in Windows Subsystem for Linux (WSL) with the curl installer and signed in there, launch the script from inside WSL too. That is how it finds the sign-in.

## I ran `ant auth login`, but those credentials aren't being used

See whether `ANTHROPIC_API_KEY` is set in your environment. The SDK and the CLI apply your signed-in credentials automatically only when that variable is absent.

## My API key worked earlier and is gone in a new terminal

The usual command sets the key for one shell session:

```bash
export ANTHROPIC_API_KEY="sk-ant-..."
```

Run it again in the new session. Once the variable exists, the SDK and `ant` both read it by themselves.